**Reference card: two request builders for Claude Managed Agents in the Java SDK**

Changing an agent's standing instructions and sending a session one message use separate builders, packages and IDs. An agent is the stored configuration; a session is a run of that agent.

| | Change the system prompt | Send a user message |
|---|---|---|
| Client branch | `client.beta().agents()` | `client.beta().sessions().events()` |
| First argument | agent ID | session ID |
| Params class | `AgentUpdateParams` | `EventSendParams` |

The agent branch also holds `versions().list` and `archive`, which likewise take the agent ID.

**Changing the system prompt.** The builder carries the current version and the new prompt, and the returned object reports the resulting version.

```java
import com.anthropic.models.beta.agents.AgentUpdateParams;

var updatedAgent = client.beta().agents().update(agent.id(), AgentUpdateParams.builder()
    .version(agent.version())
    .system("You are a helpful coding agent. Always write tests.")
    .build());
System.out.println("New version: " + updatedAgent.version());
```

**Sending a user message.** Two builders nest here, so two imports are needed. The inner builder receives the text through `addTextContent`, and the outer one receives the finished event through `addEvent`.

```java
import com.anthropic.models.beta.sessions.events.BetaManagedAgentsUserMessageEventParams;
import com.anthropic.models.beta.sessions.events.EventSendParams;

var message = BetaManagedAgentsUserMessageEventParams.builder()
    .addTextContent("Review the auth module")
    .build();

client.beta().sessions().events().send(session.id(),
    EventSendParams.builder().addEvent(message).build());
```

Place this send after the session's event stream has been opened, since earlier events are not delivered on the stream.